Nightly pipelines handle every release for a podcast-hosting service, and the job reads artifact digests from a variable that an earlier step sometimes leaves blank. The same job is now meant to give Claude Enterprise access to an internal episode-catalog MCP server.

That access comes from an MCP tunnel, and its stack installs on Kubernetes with Helm 3.19 or later:

```bash
helm install mcp-tunnel \
  oci://us-docker.pkg.dev/anthropic-public-registry/charts/tunnel:<chart-version>@<chart-digest> \
  -n mcp-tunnel \
  -f values.yaml &&
  kubectl -n mcp-tunnel rollout status deployment/mcp-tunnel
```

The release name must keep `mcp-tunnel` in it. The blank variable is a real hazard here: given an empty digest, Helm installs whichever chart the registry serves, which may differ from the one the team verified. The pipeline therefore has to stop whenever the digest value is empty, before it reaches `helm install`.